After running four separate extractions, a finance intern pasted the results into one long block with rows of dashes between them. Scrolling through it, she could no longer tell where the second quarter ended and the third began.

The Claude Cookbook recipe "Using Haiku as a sub-agent" (March 13, 2024) labels each Claude Haiku 5.5 output with XML tags, producing sections like `<info quarter="Q4">...</info>` in one string. In its Python code, each item of `extracted_info_list` is a tuple of extracted text and PDF path:

```python
extracted_info = ""
for info in extracted_info_list:
    extracted_info += (
        '<info quarter="' + info[1].split("/")[-1].split("_")[1] + '">' + info[0] + "</info>\n"
    )
```

The label comes from the file name. Splitting on `/` isolates `FY23_Q4_Consolidated_Financial_Statements.pdf`, and the second underscore-separated piece is `Q4`. Her own files need the quarter in that position, or she has to adjust the parsing.